**`chat.fontSize` and `chat.fontFamily` in the Claude Code VS Code extension**

`chat.fontSize` and `chat.fontFamily` are settings that the Claude Code VS Code extension began respecting throughout its entire UI in version 2.0.35, released on November 6, 2025. The same improvement changed the timing as well: font changes were applied immediately, and no reload was required for them to take effect.